A technical lead wants something to judge whether Claude has really finished a task before it ends its turn. She tried a shell script full of keyword checks, but deciding whether work is complete takes reading and judgment.

Claude Code hooks, handlers that run automatically at points in a session, can be LLM prompts or subagents as well as shell commands. These prompt hooks and agent hooks take the common hook fields plus two of their own. The `prompt` field is required and holds the text sent to the model:

```json
"prompt": "Decide whether the requested work is complete: $ARGUMENTS"
```

Here `$ARGUMENTS` stands for the hook's input JSON. The `model` field is optional and picks the model that does the evaluation. If she leaves it out, the hook uses the model that Claude Code uses for background functionality.